**We've got a Claude Managed Agents setup where some tool calls take a while. Is there anything that lets the agent carry on, and reply to people, while those calls are still going?**

Yes, the feature is called async tools. With async tools turned on for a session in Claude Managed Agents (beta), the agent can continue its work and respond to messages while its tool calls are running. Be aware of one consequence before enabling it: async tools change how your client answers tool calls. Review Anthropic's guide, Async tools in Claude Managed Agents, and check your tool-handling code against it first. The setting is the `async_tools` field, set to `{"type": "enabled"}` when you create the session.